# Sorting exercise: your key, Anthropic's encryption, or not stored?

An organization on Claude Platform uses customer-managed encryption keys (CMEK), which encrypt stored data under the customer's key. Place each item in one group: encrypted under the customer's key, held under Anthropic-managed encryption, or not stored by Anthropic.

1. A prompt sent to a workspace on legacy zero data retention (Legacy ZDR)
2. Sealed Safety Data from a keyed workspace using Enterprise Frontier Safeguards (EFS, in beta)
3. A match indicator from an automated safety scan
4. Material reported to NCMEC under 18 U.S.C. § 2258A
5. Specific records preserved over an imminent threat of violence

**Item 1: not stored.** Anthropic keeps neither prompts nor responses under Legacy ZDR. CMEK would have nothing to encrypt, which is why such a workspace can't take a key.

**Item 2: customer's key.** Anthropic encrypts the data under that key, then writes it to the bucket the customer owns. EFS is zero data retention (ZDR), making it the way to have ZDR and a key in one workspace.

**Item 3: Anthropic-managed encryption.** Match indicators, like pattern identifiers, are safety screening metadata: records derived from automated scans, not conversation content. They stay readable after the customer revokes the key.

**Item 4: Anthropic-managed encryption.** A legal requirement to retain records is one of three narrow cases in which Anthropic may preserve specific records outside the key.

**Item 5: Anthropic-managed encryption.** This falls under exigent risk of serious harm, which also covers CBRNE weapons development and offensive cyberattacks.

The third preservation case has no item above. It is a violation of Section D.4 of Anthropic's Commercial Terms of Service, or equivalent terms in another applicable agreement.